**Q: Opus 4.6 in Claude Code, must go through one Bedrock inference profile. Config?**

Add a `modelOverrides` entry to `settings.json`, with the Anthropic model ID `claude-opus-4-6` as the key and the Amazon Bedrock inference profile ARN as the value:

```json
{
  "modelOverrides": {
    "claude-opus-4-6": "arn:aws:bedrock:us-east-1:123456789012:inference-profile/example"
  }
}
```

Replace the example ARN with your own profile's ARN. With this mapping, Claude Code routes every call for Opus 4.6 to the named inference profile, because the model picker entry uses its mapped value when calling the provider API. The key is accepted in user, project, local and managed settings files.